**Q: I learn better from a walkthrough. If someone types "Python functions" into a video script app that routes requests with Claude, what happens step by step?**

In a routing workflow, the input is categorized first and then handled by a specialized prompt. For this topic it goes like this:

1. The application sends a user message asking Claude to categorize the video topic "Python functions".
2. Claude replies "Educational", the likely category for this topic.
3. The server takes its educational prompt and sends it to Claude with Python functions as the topic.
4. Claude replies with the script.

The prompt in step 3 might read: "Develop a clear, engaging script about Python functions that transforms complex information into digestible insights using relatable examples and thought-provoking questions."